**Q: We're picking a cloud for our Claude deployment. Does the choice affect whether we can use `strict: true` on tools?**

Strict tool use, the feature that makes Claude's tool inputs follow your JSON Schema, has stable status on each of these platforms:

- Claude API
- Amazon Bedrock
- Amazon Bedrock (bedrock-runtime)
- Claude Platform on AWS
- Claude Models on Google Cloud (Anthropic managed)
- Claude Models on Google Cloud (Google managed)
- Microsoft Foundry

If your candidates come from that list, the feature's status won't decide the question, because it is stable rather than beta on all seven. You still need a model that supports strict tool use, for example `claude-opus-5-6`, `claude-sonnet-5-6`, or `claude-haiku-5-5`.